**Q: MCP servers work on all providers in Claude Code, so MCP tool search does too, right? We run on Foundry and Vertex.**

MCP servers do work on every provider, but tool search has two exceptions, and they concern exactly those platforms.

On Microsoft Foundry, Claude Code's MCP tool search isn't supported on deployments hosted on Azure.

On Google Cloud (Google managed), the Google-operated offering in Agent Platform that was formerly Vertex AI and that you select with `CLAUDE_CODE_USE_VERTEX`, the limit depends on the model. Tool search isn't supported on models earlier than Claude Opus 4.5, Claude Sonnet 4.5, and Claude Haiku 4.5.

So check where your Foundry deployment is hosted, and check the model version you've selected on the Google side.